**`REDLINING.md` and `OOXML.md` in the DOCX example Skill**

`REDLINING.md` (tracked changes) and `OOXML.md` (OOXML details) are the advanced files in Anthropic's DOCX example of an Agent Skill, and Claude reads them only if the user needs those features. They illustrate the conditional details pattern, where the basics remain in the main `SKILL.md` file and advanced material is linked.

```markdown
# DOCX Processing

## Creating documents

Use docx-js for new documents. See [DOCX-JS.md](DOCX-JS.md).

## Editing documents

For simple edits, modify the XML directly.

**For tracked changes**: See [REDLINING.md](REDLINING.md)
**For OOXML details**: See [OOXML.md](OOXML.md)
```